The IAM wildcard `aws-external-anthropic:*File` is a poor stand-in for the Files API actions on Claude Platform on AWS. It matches `CreateFile`, `GetFile`, and `DeleteFile`, but skips `ListFiles`, whose name ends in "files". IAM matches action names case-insensitively and "Profile" ends in "file", so the pattern also catches `CreateUserProfile`, `GetUserProfile`, `UpdateUserProfile`, and `DeleteUserProfile`. A policy aimed only at files should list `CreateFile`, `GetFile`, `ListFiles`, and `DeleteFile` by name.